Typing `claude --chrome` at the start of every session gets repetitive if you often give Claude Code browser tasks. You can make the browser connection automatic instead, and you only have to do it once, because the terminal CLI and VS Code read the same preference. From the terminal, open the `/chrome` menu and choose to turn Chrome on by default. From VS Code, enter `/chrome` in the extension's prompt box and flip the switch shown there. That shared preference for the Claude in Chrome integration is called **Enabled by default**.